A correct client name on the approval prompt and a valid metadata document at the server do not prove that the real MCP (Model Context Protocol) client is on the other end. Someone can submit a legitimate client's metadata URL as their own client_id, bind to the localhost port that client uses, and capture the authorization code once the user approves. Everything visible looks right, which makes the attack hard to spot. SEP-991, the now-finalized proposal created 2025-07-07, names this risk localhost URL impersonation and states that Client ID Metadata Documents alone do not stop it.